**Session on self-hosted Managed Agents starts, then hangs with no error**

*It even called an MCP tool successfully before freezing. Surely the session would have refused to start if my worker were down?*

It wouldn't have. A self-hosted Claude Managed Agents server starts sessions even without a worker, the process that polls an environment for work. The session proceeds until the first call that needs a worker, and there it stalls without reporting an error.

Your successful MCP call fits this pattern, since MCP tools and web tools don't need a worker. A session can use them normally and only stall later. Check whether a worker is polling the session's environment, and keep one polling each environment that you use.